Multilingual support, listed among the features of Claude Platform, refers to Claude working in many languages. Performance in those languages is described as strong relative to English, which serves as the point of comparison. English is therefore only one of the languages in which an application can use Claude.